**Reference: Anthropic SDK Packages and Entry Points for Claude Models on Google Cloud (Google managed)**

The Anthropic client SDK reaches Claude Models on Google Cloud (Google managed), which Google operates in Agent Platform, through a Vertex entry point in each language. The name of that entry point and the packages to install vary, as the table shows.

| Language | Entry point | Install |
| :---- | :---- | :---- |
| Python | `AnthropicVertex` | `pip install -U "anthropic[vertex]"` |
| TypeScript | `AnthropicVertex` | `npm install @anthropic-ai/vertex-sdk` |
| C# | `AnthropicVertexClient` | `dotnet add package Anthropic.Vertex` |
| Go | `vertex.WithGoogleAuth()` | `go get github.com/anthropics/anthropic-sdk-go/v2` and `go get github.com/anthropics/anthropic-sdk-go/v2/vertex` |
| Java | `VertexBackend` | `com.anthropic:anthropic-java:3.27.0` and `com.anthropic:anthropic-java-vertex:3.27.0` |
| PHP | `Anthropic\Vertex\Client` | `composer require anthropic-ai/sdk google/auth` |
| Ruby | `Anthropic::VertexClient` | `bundle add anthropic` and `bundle add googleauth` |
| Rust | `vertex::Client` | `cargo add anthropic --features vertex` and `cargo add tokio --features macros,rt-multi-thread` |

A few patterns make the list easier to remember. Python and Rust switch on Vertex support as an option of the `anthropic` package, using the `[vertex]` extra in Python and `--features vertex` in Rust, and Rust also adds `tokio`. TypeScript and C# each need one install command for a package with Vertex in its name. Go and Java fetch two things, the main SDK and a Vertex companion, and the Java artifacts can be declared in either Gradle or Maven. PHP and Ruby pair the Anthropic package with a Google authentication library, `google/auth` for PHP and `googleauth` for Ruby.